**A conversation between two engineers about a router that edits history**

*Priya:* Our router tidies up the first user message whenever it changes Claude models. The downgrade request returned 200 with `prefix_mismatch_behavior` in `"error"` mode, so I assumed the edit was harmless.

*Tomas:* What did the Claude API report on that turn?

*Priya:* Just `model_binding_mismatch`.

*Tomas:* That tells you nothing about the edit. Preserved thinking applies two checks to a replayed `thinking` block. The model check comes first and asks whether this model reads blocks from the one that produced them. The prefix check follows and asks whether earlier content is unchanged. The older model couldn't read our blocks, so they never got as far as the prefix check, even in `"error"` mode.

*Priya:* Then when do we find out?

*Tomas:* The edit stays hidden for a single request. The next Claude Fable 5.1 turn treats it as a normal prefix break. In `"error"` mode that is a 400, and in `"drop_block"` mode it is `prefix_binding_mismatch`.

*Priya:* Could we edit first and then move up to a stronger model, so it starts fresh?

*Tomas:* No. A model that reads another model's blocks runs the prefix check on them as well, so the earlier edit still counts after an upgrade. It was observed on 2026-10-14 with Claude Opus 5.5 reading Claude Sonnet 5.5 and Claude Haiku 5.5 blocks. An untouched history gave `[]`. Once the first user message was edited, the blocks were dropped with `prefix_binding_mismatch`.

*Priya:* I'll remove the tidying step.